# Code review: a helper that renames the latest session (Python Agent SDK)

A teammate submitted this helper, built on the Python Agent SDK (`claude_agent_sdk`):

```python
from claude_agent_sdk import list_sessions, rename_session

async def label_latest(title):
    sessions = list_sessions(directory="/path/to/project", limit=1)
    if sessions[0].custom_title is None:
        await rename_session(sessions[0].session_id, title)
```

**Remove the `await`.** `rename_session()` is synchronous and returns `None`, so the helper can be a plain function.

**Guard the index.** `sessions[0]` fails on an empty list. Test `if sessions:` first.

**Drop the `custom_title` check.** It looks intended to detect whether a user already named the session, but `SDKSessionInfo.custom_title` holds the auto-generated title when no user title is set, so the test can skip sessions nobody named. `summary` would not serve either, since that display title may be the custom title, the most recent prompt, an auto-generated summary or the first prompt. If the worry was only renaming twice, no protection is needed: each call appends a custom-title entry, repeats are safe, and the most recent title wins.

**Handle the errors.** The function raises `ValueError` for a `session_id` that is not a valid UUID or for an empty `title`, and a title made only of whitespace counts as empty because it is checked after stripping. It raises `FileNotFoundError` when the session cannot be found.

```python
from claude_agent_sdk import list_sessions, rename_session

def label_latest(title):
    sessions = list_sessions(directory="/path/to/project", limit=1)
    if sessions:
        try:
            rename_session(sessions[0].session_id, title)
        except (ValueError, FileNotFoundError) as exc:
            print(f"Rename failed: {exc}")

label_latest("Refactor auth module")
```

After a successful call, later reads show the new title in `custom_title`. The rename omits `directory`, so it searches all project directories for the ID.